Two friends compare notes on the same dead end. One builds a birdwatching app from her individual Claude Console account, and the other works at a print shop on the claude.ai Team plan. Both want to pull spending data by script.

For Console organizations, the Usage and Cost Analytics API (beta) takes an Admin API credential, and that is the obstacle in both cases. An individual Claude Console account can't create an Admin API key. The app builder must first set up an organization on the Organization settings page of the Claude Console, at `platform.claude.com/settings/organization`.

The print shop's case differs, because the Admin API isn't available to organizations on the claude.ai Team plan. If the company also has a Claude Console organization, though, it can use the Admin API with that organization.